"Do we have to pick one discount or the other?" asks the founder of an essay-grading startup. Every grading request carries the same long rubric, and teachers are happy to get scores the next day.

No choice is required. The Message Batches API handles Messages requests asynchronously and cuts costs by 50 percent. It also supports prompt caching, where repeated content such as the rubric is marked with `cache_control` for reuse. The pricing discounts of the two features can stack, which saves more than either one alone.

The forecast needs a range, though. Cache hits inside a batch come on a best-effort basis, and users typically see hit rates from 30 percent to 98 percent, depending on their traffic patterns. The founder should model both ends of that span and avoid assuming that every essay after the first reads the rubric from the cache.